A support messenger conversation with Anthropic about a Claude or Console account includes only the person who started it. Colleagues are added through email rather than through the messenger: reply to the conversation from its email thread and cc the colleague, such as the affected user or an IT admin. Once they are copied, their replies join the same conversation.